"I'll send you a status note by Friday," Devendra told his manager during a Monday call. He is a civil engineer juggling two bridge inspections, and by Thursday the promise has slipped his mind. He wishes something would remember what he said he'd do and give him a head start on it.

Keeping track of commitments is one of the things Claude Duet does. Claude Duet is Anthropic's proactive agent for work, meaning it picks up tasks without waiting to be asked. It tracks what a user has committed to, such as an update promised to a manager, and it can draft that update proactively. The draft goes to the user for review, so Devendra would read it first. Claude Duet can tee up drafts in the apps he uses while he stays in control of what gets sent.